**Correct roles, but a boundary in the way**

Amara, a cloud engineer at an online bookseller, has triple-checked the roles she granted for Claude, yet its Google Cloud requests from Slack are still refused. Then she remembers that some of the company's projects sit behind a Google service boundary.

If a project that a Claude Tag Google Cloud identity connection uses is inside a VPC Service Controls perimeter, the perimeter can refuse Claude's requests. Up to three requests are involved:

- exchanging Claude's token (`sts.googleapis.com`, in the workload identity pool's project)
- acting as the service account, if the connection names one (`iamcredentials.googleapis.com`, in the service account's project)
- calling a Google API such as `storage.googleapis.com`, in the project that holds the resource

For each one, Amara checks whether its project is inside a perimeter that restricts that API. Where it is, she adds an ingress rule to that perimeter.